"Which of these registrations do I open?" asks a new hire at a font-licensing marketplace. Designers already log in to the site with Claude, the company keeps a separate app for Linked billing, and the goal is to let newcomers register while they add the marketplace's connector in Claude.

For sign-up from a connector, the OAuth app in the Claude Console is picked by the first case that fits:

1. If the product already supports signing in with Claude, open that app. A separate Linked billing app doesn't change this.
2. Otherwise, create an app that is a confidential client.

The marketplace matches the first case, so the hire opens the app behind the website login. Sharing it matters because each app gives a person a different `sub` identifier. Signing in with Claude is in beta, so endpoints, parameters and behavior can change.